**Q: Logs say the bootstrap fetch got a 200, yet Claude Desktop didn't apply anything. How?**

Check the body. Claude Desktop requires its bootstrap server, the HTTPS endpoint you host to return a user's configuration, to send a JSON object. A `200` carrying anything else is a parse error. That includes an empty body, an HTML page from a captive portal or load balancer, and a JSON array, which is valid JSON but not an object.

Your server may be producing a correct response while something between it and the device substitutes its own. Compare what the device receives with what your server sends, and make sure intermediate proxies do not rewrite the response.